A hobbyist building a hiking app keeps typing "a bit warmer" and "less bouncy" into prompts, and words never quite capture the shade or motion he has in mind.

Nate Parrott, the Anthropic product designer who built Claude Design, described projects on July 24, 2026 that replace description with controls. In one, he asked Claude to let him tweak an app's color scheme with Instagram-style sliders and presets rather than describing colors in words. In another, a subway-times app, adjustable animation controls let him dial in the physics of the motion. The hobbyist could ask Claude Design for similar controls. Parrott also mentioned a third project: he and two teammates had been working on a new design for the Claude Design editor, inside the tool. He said they would not ship it as-is, and that it was how they explored what the product could become.